**Could we buy extra time on data that's close to the end of its retention period by switching off our encryption key in Claude's CMEK setup?**

That won't work. Disabling a customer-managed encryption key (CMEK) doesn't pause retention periods; they keep running the whole time the key is off. What disabling does is block access: within about an hour, Anthropic can't decrypt the data that the key protects, and requests fail. Re-enabling the key, or restoring Anthropic's access to it, brings back access to that data, but the days spent disabled have counted toward retention like any others. Factor that in before leaving a key disabled for long.